A session in Claude Managed Agents sometimes has to use a particular user's credentials for a third-party service. Registering those credentials again for every new session is unnecessary. You register them a single time in a store of per-user credentials and refer to that store by ID at session creation. Such a store is called a vault.